**Q: My draw calls right after starting Zoom camera mode do nothing, and there's no visible error. Does camera mode run in a different browser from immersive mode?**

It does. In the Zoom Apps Layers API, immersive mode runs in a standard WebView, while camera mode runs in CEF (Chromium Embedded Framework), which has an initialization delay. The partner-built Zoom plugin's zoom-apps-sdk skill marks this race condition as critical: drawing too early fails silently.

Its quick start waits for CEF by drawing inside an event listener:

```javascript
await zoomSdk.runRenderingContext({ view: 'camera' });

zoomSdk.addEventListener('onRenderedAppOpened', async () => {
  // draw calls go here
});
```

The skill's stated solution to the race is to retry the draw call with exponential backoff, beginning with a 200ms wait and allowing five attempts by default.